Lena's HR help desk gets dozens of questions a day about one employee handbook. She wants a single Python function that takes any question and always refers to the same stored PDF.

She has uploaded the handbook once to the Files API, the part of the Claude API that stores files, and saved the returned ID as `file_id`. With the Anthropic Python SDK and `client = anthropic.Anthropic()`, each request combines a document block naming that ID with a text block holding the question:

```python
def ask(question):
    content = [
        {"type": "document", "source": {"type": "file", "file_id": file_id}},
        {"type": "text", "text": question},
    ]
    return client.messages.create(
        model="claude-opus-5-5",
        max_tokens=4096,
        messages=[{"role": "user", "content": content}],
    )

leave = ask("How many weeks of parental leave do employees get?")
vacation = ask("Can I carry unused vacation days into next year?")
```

Both questions share one upload. The handbook counts as input tokens in each of the two requests.